A developer writing a hotel booking tool in C# has Claude returning guest requests as a `GuestRequest` record, but cannot find where the filled-in object lives and is about to deserialize the reply text by hand.

That step is unnecessary with the Claude C# SDK's helper for structured outputs, the feature that holds Claude's response to a schema. After a call to the generic `Messages.Create<T>()`, the parsed object sits on the content blocks and is read with `block.Parsed()`. A LINQ chain calls `Parsed()` on each block, filters to the record type, and takes the first match.

```csharp
var response = await client.Messages.Create<GuestRequest>(new MessageCreateParams
{
    Model = Model.ClaudeOpus5_6,
    MaxTokens = 1024,
    Messages = [new UserMessageParam { Content = "Extract: Mei Lin wants a late checkout." }],
});

if (response.Content.Select(block => block.Parsed()).OfType<GuestRequest>().FirstOrDefault() is { } request)
{
    Console.WriteLine(request);
}

public record GuestRequest
{
    public string Name { get; set; } = "";
    public bool LateCheckout { get; set; }
}
```